Finding out who really overspent in the Claude Cookbook's mock expense API (November 24, 2025) takes four ordered steps. The team members are retrieved, each person's expenses are pulled, those above the standard $5,000 budget are identified, and only then are custom budget exceptions looked up. Traditional tool calling spends several round trips on this chain and checks the exceptions one at a time. Programmatic Tool Calling (PTC) on the Claude API instead has Claude write code that runs the whole sequence in the code execution environment. The final, dependent lookup is the mock tool `get_custom_budget(user_id)`.